Deal analysis that takes weeks can be shortened to days when data from multiple sources is synthesized for the deal team. That synthesis is the due diligence and research use case of Claude for Financial Services, Anthropic's solution that includes Claude Enterprise with specialized financial analysis capabilities. The product's purpose is research and analysis, which excludes investment advice.